# Design note: the browser sign-in flow for Claude Desktop on 3P with Microsoft Foundry

**Context.** Claude Desktop on 3P (third-party) will reach Claude models on Microsoft Foundry with in-app Entra ID sign-in. The tenant has a Conditional Access policy that blocks the device-code authentication flow, which is the app's default.

**Decision.** Set `inferenceFoundryAuthFlow` to `browser`, so that users sign in through the system browser.

**Reasons.** Conditional Access policies that block device-code authentication do not apply to the browser flow. The browser flow also completes sign-in with **Allow public client flows** left off. The device-code flow needs that setting, as Entra ID rejects device-code sign-in without it.

**Registration work.** The application is registered in the Microsoft Entra admin center (https://entra.microsoft.com) at **Identity → Applications → App registrations → New registration**, and its **Directory (tenant) ID** and **Application (client) ID** are recorded for the managed configuration. Under **Authentication**, the administrator selects **Add a platform → Mobile and desktop applications** and adds one redirect URI:

```
http://127.0.0.1/callback
```

The host has to be the literal address `127.0.0.1`. Writing `localhost` is a mismatch, because Entra ID ignores only the port and requires the scheme, host and path to be identical. The **Azure Cognitive Services** **Delegated** permission **user_impersonation** is added too, as it is for every flow, followed by **Grant admin consent**.

**Alternative considered.** The broker flow (`inferenceFoundryAuthFlow` set to `broker`) signs users in through the OS identity broker. Moving to it would mean enabling **Allow public client flows** and adding the platform's broker redirect URI under **Mobile and desktop applications**.